A veterinary clinic's scheduling assistant has three jobs: edit files, call a home-grown appointment lookup function, and reach an outside inventory service exposed as an MCP server. The developer has collected all of it in one list and is unsure where the server's connection belongs.

The Claude Managed Agents agent object, the stored configuration created through `POST /v1/agents`, splits this across two optional top-level arrays. `tools` holds the agent toolset, the MCP toolset and custom tools. `mcp_servers` is separate and holds the MCP server connections.

For the clinic, the agent toolset and the custom appointment lookup go in `tools`. The connection to the inventory service goes in `mcp_servers`, while the MCP toolset entry sits in `tools`. Neither array is required, so a simpler agent can omit either or both; only `name` and `model` must be present.